**Q: "The evolution of agentic surfaces: building with Claude Managed Agents" came from Anthropic's Applied AI people, yes? Who exactly?**

Yes. Gagan Bhat and Isabella He wrote that claude.com article, and both are credited as Members of Technical Staff on Anthropic's Applied AI team. The article describes that team as working at the intersection of product, research, and the customers building on Claude. Bhat and He cover how Anthropic's agentic building blocks evolved, why Anthropic built Claude Managed Agents (its suite of composable APIs for building and deploying production-grade agents), and how teams use it in production. The authors also thank Hema Thanki, Jess Yan, and Molly Vorwerck for their contributions.